tres-report-analyzer, a skill in the TRES Finance plugin for Claude Code, recognizes several multi-tab TRES exports by their layout. Realized Gains & Losses has `Summary Per Asset`, `Summary Per Year`, `Summary per Tx Activity` and `raw_data` with a Realized Gain column. Asset Balances V2 has `Asset Balances - PT`, `Cost Basis` and `raw_data`. Asset Balances - Archives has `Fiat Value Summary`, `Amount Summary By Application`, `Amount Summary` and `raw_data`. Asset Roll Forward has `Overview` and `raw_data` with a Safety Check column. ERP Pre-Sync has `Chart of Accounts Summary` and `raw_data` with Configuration Status.